**Briefing for administrators: Claude Code 2.1.329**

Four groups of changes in Claude Code 2.1.329 concern people who manage deployments.

**Gateway exposure.** While `access_control.allow_cidrs` is empty, the gateway used to show a start-up warning. That warning became a notice given at every start and boxed in text logs. Its instruction is never to expose the gateway to the public internet.

**Code Mode and telemetry.** Code Mode, where a script makes tool calls, may be switched on alongside OpenTelemetry events and metrics, and every tool call from the code sends its events. Tracing remains the exception and keeps Code Mode off. The mode was also changed to start on setups that have turned off telemetry, nonessential traffic or feature flags. Managed settings let an administrator keep it off.

**New diagnostic rows.** `/status` gained a "Marketplace auto-update" row, which names the managed marketplaces that get no automatic updates and gives the reason. In `/mcp`, a server's page gained a "Server message" row, which carries the JSON-RPC error message from a remote HTTP MCP server that refuses the connection.

**Self-hosted runner clones.** When a second host name supplies a clone of the same owner/name, that clone goes under `_repos/clones/<host>/` in the base folder, and no clone moves. Repositories with unusual characters in their address path need more attention, because they clone anew in a new folder. Rules and volumes that name the old folder stop applying, and the old clone stays put.